An Enterprise member who wants to work from a browser or a phone depends on an owner's decision, because web and Claude Mobile access to Claude Cowork exists on Enterprise plans only after an owner enables it. Subscribers on Pro, Max, and Ultra have Cowork on web and mobile as part of their plan, and Team members have it as a beta.